The paid media recap is due every Monday morning, so Grace has been giving up Sunday evenings to prepare it. She already has a customized /performance-report skill from the Marketing plugin in Claude Cowork and wants it to run without her starting it.

Claude Cowork can run a task on a schedule. Grace types /schedule in the prompt or opens Scheduled in the Cowork sidebar. For example:

```
/schedule Every Monday at 8am, run /performance-report against the connected ad platforms for this campaign, refresh the artifact, write the recap deck to the performance folder, and post the top-three digest to #paid-media.
```

The result is a weekly scheduled task. Each Monday at 8am, the customized skill pulls fresh data, refreshes the shared artifact, rebuilds the deck, and posts the digest automatically.